**Q: Our `PostToolUse` hook checks shell output in Code sessions on Claude Desktop on 3P, and sometimes it gets nothing at all. It seems to happen when people type while a command is still going. Bug on our side?**

It's a known case. In Claude Desktop 20.24353.0 or later, if the user sends a message while a shell command runs in a Code session, a `PostToolUse` hook can run before the command ends and receive no output. To prevent it, set `CLAUDE_CODE_DISABLE_BACKGROUND_TASKS` to `1` in the `env` of your Claude Code managed settings:

```json
{
  "env": {
    "CLAUDE_CODE_DISABLE_BACKGROUND_TASKS": "1"
  }
}
```

Deploy the change by the procedure for adding a key to Claude Code managed settings, since new managed settings can replace Claude Desktop's policy, including the sandbox.